**Where Cowork browser traffic originates**

Cowork browser traffic on Claude Team and Enterprise plans comes from the user's machine, where the desktop app runs. This applies when Claude opens websites through the desktop app's built-in browser or through Claude in Chrome. To a site operator, the visits look like traffic from that device. That remains true even when the member steers the session from web or mobile.